# Checklist for server authors: when to wait and when to just acknowledge in MCP tasks

These checks cover a Model Context Protocol (MCP) server that implements the Tasks Extension, which lets `tools/call` return a task handle for the client to poll. They reflect SEP-2663, created 2026-04-27. The proposal is Final and preserved as a historical record, so later protocol changes appear only in the current specification.

- **Input comes before the handoff.** Some tools need elicitation over `InputRequiredResult`, part of multi round-trip requests (MRTR), before they can create a task. Such a server SHOULD settle all MRTR exchanges synchronously and only then respond with `CreateTaskResult`.

- **Creation is worth waiting for.** A task has to be findable through `tasks/get` by the time its creation is reported. Strong consistency here spares clients from speculative polls meant to work out whether a task was silently dropped or is still to be created. Distributed systems that did not already behave this way take on extra latency, a cost accepted in exchange for simpler clients and the removal of undefined behavior.

- **Cancellation needs no state lookup.** Under the `2025-11-25` design, `tasks/cancel` answered with a task showing its state just after the attempt, which implied a synchronous read. SEP-2663 replaces that with an acknowledgment, since a separate worker often decides whether and when to honor the request. Treat the call as a signal.

- **Invalid requests still get errors.** The acknowledgment-only replies of `tasks/update` and `tasks/cancel` exist to keep synchronous state reads out of the success path. A clearly invalid request, such as one with an unknown `taskId`, SHOULD be rejected with an error, which for that case is `-32602` (Invalid params). The client then learns of the problem at once instead of inferring it from later `tasks/get` polls.